# Architecture decision record: stop at Claude Opus 5 for the refactoring bot

**Context.** The bot runs on Claude Opus 4.8 through the Claude API. We want a stronger model, thinking switched off for trivial edits, and a forced `tool_choice` on the patch step.

**Decision.** Adopt Claude Opus 5 now and defer Claude Opus 5.5.

**Reasons for Opus 5.** It is a drop-in upgrade with Opus 4.8's feature set and $5 / $25 per MTok (million input / output tokens). It is a step-change for complex agentic coding and enterprise work, strongest on deep reasoning, agentic and long-horizon work, and test-time compute scaling. It costs half as much as Claude Fable 5.1, though the Fable models stay the highest-capability tier. The prompt-cache minimum falls from 1024 tokens to 512, so our 700-token prefix clears it. The 1M context window is both default and maximum, max output is 128K, fast mode is offered on the Claude API only, and the rate-limit bucket is separate from the combined Opus 4.x pool.

**Constraint.** On Opus 5, `thinking: {type: "disabled"}` works only at effort `high` or lower; `xhigh` or `max` returns a 400. Omitting `thinking` equals `{type: "adaptive"}`, effort runs through `max`, and raw thinking tokens are never returned.

**Why defer Opus 5.5.** It is cheaper at $4 / $20 (cache reads $0.20) with the same context, output limit, tokenizer and feature set, but it has four breaking changes. Thinking can't be disabled (effort, default `medium`, is the only control), forced `tool_choice` returns a 400, thinking blocks are tied to the model and the conversation, and computer use needs `computer_toolset_20260801`. The first two require rewriting the bot.